**Q: Our product team wants a Claude-powered research assistant for market questions. What does Anthropic recommend we build into the prompts?**

Claude's latest models are effective at finding and synthesizing information from multiple sources, and Anthropic's prompting guidance for current models (Claude 4.6 and later, plus Claude Haiku 4.5) names three practices for getting the best results. One is clear success criteria: define what a successful answer to the research question looks like. Another is source verification, which means asking Claude to check information across multiple sources. The third applies to complex tasks, where you prompt a structured approach, for example developing competing hypotheses, tracking confidence levels in progress notes, self-critiquing the plan regularly, and keeping a research notes file up to date.